Registering a key or creating the workspace should wait when a company offering Enterprise Frontier Safeguards (EFS) intends to use a key, whether its own or a customer's. Keys aren't required, and access may take a day longer than EFS access. The signal to proceed is **Encryption keys** showing at platform.claude.com/data-controls/retention in the Claude Console with **Organization** selected, which marks access to customer-managed keys. The account team or support handles cases where it's still absent after a day.